Consider an engineering group that wants Google Cloud to handle who gets access and how usage is billed, while Anthropic operates the Claude API that its applications call. One of the two Claude offerings on Google Cloud is arranged this way. Developers reach the Claude API through their own Google Cloud project, and Anthropic runs the service behind it. That offering is called Claude Models on Google Cloud (Anthropic managed).